Personal Finance in Claude, which lets users connect bank and card accounts and ask about their money, was announced with a defined set of plans and a region. Anthropic's post of November 5, 2026 said the feature would start rolling out in beta that week on the Pro, Max, and Ultra plans in the US.